While building a podcast show-notes generator on a Claude 4.6 model, a developer finds an older internal script that forces the format by starting Claude's reply for it. She wants the same control over layout and wonders what to use now.

The script relies on prefilling, which means writing the beginning of the `Assistant` turn. Claude 4.6 and later models do not support prefilling, and neither does Claude Mythos Preview. Claude Platform has two replacements for these models.

The first is structured outputs, on models that support it. It is the recommended feature when the result should be JSON that follows a schema, such as episode data stored in a database.

The second is system prompt instructions, which suit free-form show notes:

```text
Begin directly with the episode title, without an introduction.
Then give a summary paragraph and a list of topics.
```